`client.Beta.Sessions.Resources.List()` is the Go and C# method that lists every resource on a Claude Managed Agents session (beta). It calls `GET /v1/sessions/{session_id}/resources`, and the listed entries include the IDs used for deletes. The same operation has these names elsewhere:

- Python, TypeScript and Ruby: `client.beta.sessions.resources.list()`
- Java and Rust: `client.beta().sessions().resources().list()`
- PHP: `$client->beta->sessions->resources->list()`
- CLI: `ant beta:sessions:resources list`